**Probe results in the oncall-kit example `STACK.md`**

In the fictional run1-webshop `STACK.md` of anthropics/oncall-kit, every capability binding is accompanied by the outcome of a probe, meaning a trial use of the connection. The `metrics` probe listed dashboards, the `logs` probe ran a test query, and the `code` probe read CODEOWNERS and recent PRs. Successful probes get a ✅. A partial failure gets a ⚠️ and is carried down into the Gaps list, as happened with `pager`, where reading incidents worked but listing services returned a 403.